A veterinary appointment service renamed its Claude account login yesterday, and Anthropic is now looking at the change. Today a developer needs to add two return addresses, one on `127.0.0.1` and one on `clinics.example.com`. An older address on an authentication vendor's domain is already registered.

Sign in with Claude (in beta) applies tighter rules to redirect URIs, the addresses browsers return to after sign-in, while the OAuth app is under review:

- **Any redirect URI change** needs the homepage on a proven domain. That includes adding the local address, which needs no proof outside a review.
- **Each new URI that isn't local** must be on a proven domain as well. If `example.com` is proven, `clinics.example.com` is covered as a subdomain.
- **Registered URIs** need no proof, so the vendor address can stay as it is.